**Writing an exhaustive switch over a Claude Academy enrollment's `status.type`. Safe to throw on the default branch?**

Don't throw. Anthropic can add statuses, and one that your code doesn't recognize should be treated as not completed. The Admin API has four values:

- `enrolled`: the member enrolled and hasn't started a lesson or taken a quiz on Claude Academy.
- `in_progress`: the member started a lesson or took a quiz.
- `completed`: the member completed the course. This status is final.
- `withdrawn`: the member withdrew from the course.

If completion is all you care about, one comparison covers unknown values as well, shown here in Python on a parsed enrollment:

```python
is_done = enrollment["status"]["type"] == "completed"
```